**Does Anthropic's knowledge-work-plugins repo have anything for debugging Zoom Rivet apps?**

Yes. The partner-built Zoom plugin in Anthropic's knowledge-work-plugins GitHub repository has a Rivet SDK skill named `rivet-sdk`, and that skill includes a troubleshooting guide titled "Rivet Common Issues". The file is at `partner-built/zoom-plugin/skills/rivet-sdk/troubleshooting/common-issues.md`. It covers five problems: webhooks that never reach handlers, OAuth install or callback failures, multi-module runtime conflicts, API-only mode confusion, and sample parity mismatches. Each problem is laid out the same way, with the symptoms you would notice followed by a short list of checks to run, so you can match what you see to the right entry.